Lowering `max_tokens`, the Claude API's cap on response length, does not improve cost per solved task. Anthropic's coding runs tested a tight cap: it cut off a large share of attempts, and few of those attempts were solved. Each capped attempt cost less, but the runs bought proportionally fewer solves, which left the spend per solved task no better than before.